**Q: I'm new to brand protection and was surprised to see domains in an IP tracker. What does the ip-legal portfolio skill say happens if one of ours expires?**

The portfolio skill in the ip-legal plugin of Anthropic's claude-for-legal repository tracks domains alongside trademarks, patents and copyrights. It says domains renew annually or for multiple years, depending on the registrar. After a missed renewal there is typically a 30-day grace period, followed by a redemption period of about 30 days at a high fee, and then the domain drops.

The skill also warns that a domain that expires "can be sniped within the hour." It describes the grace and redemption windows as typical figures and treats its computed deadlines as reference only.